Work that AI-assisted coding sets in motion backs up later, at code review and release evidence, so accelerating a single stage of the software development lifecycle falls short. The response Anthropic's authors recommend is incremental: locate the stage with the longest wait, clear it with one team, and only then take on the next stage, without trying to change everything at once. This argument and advice appear in "The path to an AI-native SDLC", published on Claude.com on December 17, 2026.